**When blocking preview scripts in the Claude desktop app has no effect**

An administrator who tries to block scripts in SSH and WSL HTML previews by writing the key on the SSH host, or inside the WSL distribution, changes nothing, because the Claude desktop app does not look there. The key belongs in the organization's managed settings. It also does nothing for the terminal Claude Code CLI, which ignores it. Leaving it unset (the default) or setting `false` does not switch scripts off. These rules describe `disableRemotePreviewScripts`.